**Q: Why would a tool setting inherit the data retention terms of a response-format feature? I mean strict mode on tools.**

Because both run through the same grammar pipeline. Strict tool use, enabled with `strict: true` on tools, shares that pipeline with structured outputs, the Claude Platform feature that makes Claude's response follow a JSON schema. The "qualified" Zero Data Retention (ZDR) eligibility of structured outputs therefore covers strict tool use as well.

The terms are identical for both. Only the JSON schema is cached, for up to 24 hours since last use. Prompts and Claude's outputs are not stored. Restrictions apply to Covered Models.